**Q: Lag between an Anthropic reviewer viewing Claude API content and the event reaching us? Seconds, hours?**

Plan for up to 2 business days. Access Transparency, the feature that records human access to your covered content by Anthropic personnel, delivers each `anthropic_access` event to the Compliance API Activity Feed within 2 business days of the access. It is not a real-time alerting channel, and the feed's usual 1-minute indexing lag does not apply to these events.

Give your SIEM alert rules and scheduled exports a lookback window that matches those 2 business days. If you poll by `created_at` window, overlap consecutive windows by at least 2 business days, since a late-indexed event would otherwise be dropped.